A `messages` list is the core of the multi-turn pattern in the Anthropic Python SDK. Every turn has three steps: append the user message, send the whole list to the Claude API, and append the assistant's reply. Resending the history is what lets `claude-opus-5-6` answer "What's my name?" after "My name is Alice."

```python
import anthropic

client = anthropic.Anthropic()
messages = []

def send(user_message):
    messages.append({"role": "user", "content": user_message})
    response = client.messages.create(
        model="claude-opus-5-6",
        max_tokens=16000,
        system="You are a helpful assistant.",
        messages=messages,
    )
    assistant_message = next(
        (b.text for b in response.content if b.type == "text"), ""
    )
    messages.append({"role": "assistant", "content": assistant_message})
    return assistant_message

send("My name is Alice.")
send("What's my name?")
```